**We planned to update Claude Code once for the HIPAA rollout and then freeze the version. An older build will keep working, right?**

It may not. When an organization has the HIPAA configuration, a Claude Enterprise setting for organizations with a Business Associate Agreement (BAA), Anthropic's servers reject requests that come from Claude Code or Claude Desktop versions older than the minimum. The rejection happens on Anthropic's servers, and Anthropic raises the minimum over time. A frozen version that passes at rollout can therefore fall below the minimum later.

The stated minimums are Claude Code v2.1.285 and Claude Desktop v2.19675.0. Administrators should keep both apps updated so that developers stay on supported versions.